The `lockout` key of `pulse_model.json` leads the page and the reply on every run of the morning-plant-pulse skill in Claude for Manufacturing, using the words of the `safety:` lines that the engine prints. `assets` and `down` hold the machines to lock out. `cannot_tell` applies when a downtime or maintenance export is missing, unreadable, empty or may not be last night's. `always` is the standing lockout line. The lockout list reads every downtime, maintenance and output file, whereas the figures use one file per kind of export, the newest in the case of maintenance.